**My `users.csv` is full of gateway tokens. When I use the bulk option of `update-user-attrs`, how are they kept out of the conversation with Claude?**

The `update-user-attrs` command of the `claude-for-msft-365-install` plugin, which writes per-user config for the Claude Office add-in, divides the work so that values never enter the chat. You prepare the CSV. The command tells Claude to write the apply script next to it: `apply.sh` on macOS or Linux, `apply.ps1` on Windows. You review the script and run it yourself. The instructions tell Claude not to `cat` either file, and to report only the counts of successes and failures. The one-user PATCH path differs, since a secret written there lands in shell history and the transcript.